**A lapsed security control attestation feels more serious than a renewal. Shouldn't I raise `severity_id` on those when I convert Compliance API Security posture events to OCSF?**

No. The mapping to the Open Cybersecurity Schema Framework (OCSF) 1.6.0 assigns `severity_id` `1`, which means Informational, to every event built from a Security posture activity. A `lapsed` attestation and a `renewed` attestation both carry the same value:

```json
{ "severity_id": 1 }
```

Priority is expressed at the alerting stage. When an event should trigger an alert, the detection rule that raises the alert sets how urgent it is. If your team wants lapses to outrank renewals, give the rule that matches lapses the higher priority and leave the stored event at Informational.